**I want a green "Connected to Anthropic" badge in our admin dashboard, driven by the user profile object. Doable?**

Not from a link flag, since a Claude Platform user profile carries no field that says whether it's linked to an end customer's Anthropic organization. Anthropic also doesn't notify your platform when the link happens in the Verification Portal. The party who can see the link is the end customer: the linked user profile appears under **Linked accounts** in the portal. What your backend can read is different information. A retrieved user profile has a `programs` field that reports the status of each Anthropic program for that profile. A badge based on it would mean "this program applies," and you should label it that way instead of as "linked."